**Why `extensionsInfo` appears as untrusted in the MCP Inspector**

Three conditions must all hold before version 2 of the MCP Inspector uses `extensionsInfo`: delivery over HTTPS, from the same origin as the remote server's URL, without a cross-origin redirect. Otherwise it is displayed as untrusted and not acted on, which is always the outcome for inline catalog entries. Fetching over plain HTTP or from a private host still works, since local and LAN servers are legitimate targets, and each origin in a redirect chain is named. These rules govern the Server Card, an advisory description that the live connection overrides, with any mismatch displayed.